**From individual-bound agents to team-shared agents across the SDLC**

Agents that had been bound to individuals became shared by teams across the software development lifecycle (SDLC) at Mercari. This outcome is claimed in the description of a Code w/ Claude 2026 session by Yu Nakai on Mercari's shift from Human-in-the-Loop to Human-on-the-Loop. The move from individual-bound to team-shared agents is attributed there to what the company built: Agent-Spec Driven Development (ASDD) and an Agent Harness.